**zoom-meeting-sdk-windows: playing and converting PCM audio**

The zoom-meeting-sdk-windows skill, from the partner-built Zoom plugin in anthropics/knowledge-work-plugins, gives two commands for raw PCM audio captured with the Zoom Meeting SDK for Windows. The first plays the file with ffplay:

```cmd
ffplay -f s16le -ar 32000 -ac 1 audio.pcm
```

The second converts it to WAV with ffmpeg:

```cmd
ffmpeg -f s16le -ar 32000 -ac 1 -i audio.pcm output.wav
```

Both declare the same format: signed 16-bit little-endian samples, a 32000 sample rate and one channel.